**Fast mode behind an intercepting proxy**

*Q: Our proxy doesn't block Claude Code's fast mode check, it intercepts the request. Which variable handles that case?*

A: Use `CLAUDE_CODE_SKIP_FAST_MODE_ORG_CHECK`. Setting it to `1` makes Claude Code skip the client-side fast mode availability check, and it's intended for proxies that intercept the check's request rather than refuse it.

```bash
export CLAUDE_CODE_SKIP_FAST_MODE_ORG_CHECK=1
claude
```

Don't mix it up with `CLAUDE_CODE_SKIP_FAST_MODE_NETWORK_ERRORS`. That variable is for networks that block the direct request to `api.anthropic.com`: it treats a failed check as available, while still honoring a "disabled by your organization" response. Since your proxy intercepts the request, skipping the client-side check is the fit.